**Checking ASM JSON before it reaches the user**

Converted Allotrope Simple Model (ASM) files are meant to be validated every time, ahead of delivery. The basic check is:

```bash
python scripts/validate_asm.py output.json
```

To compare the result with a reference file, the command gains `--reference known_good.json`. To have warnings counted as errors, it gains `--strict`. The instruction to Claude to validate first, along with these commands, comes from `instrument-data-to-allotrope`, a skill in the bio-research plugin of Anthropic's anthropics/knowledge-work-plugins repository.